An aquarium-maintenance company has two agents, one that plans water changes and one that orders supplies. Both execute tools on company hardware. The developer wants to know what a thief could do with the credential on that hardware, and whether the agents should be grouped together.

With self-hosted sandboxes in Claude Managed Agents (beta) on the Claude API, a worker process claims work items and authenticates with the environment service key, `ANTHROPIC_ENVIRONMENT_KEY`. The key authorizes two things: polling the environment's work queue and submitting results back to sessions.

Its scope is one environment's work queue. If both agents share an environment, one key reaches the sessions of both. With an environment for each, a key reaches only its own sessions. Memory store endpoints reject this key, and workers on cloud platforms use the platform's credentials instead.